**I've been pasting my JSON schema into the user message. Is there a proper parameter for it on the Claude API?**

There is: `output_config.format`, the request field for JSON outputs (one of the two structured outputs features). It takes `type: "json_schema"` alongside a `schema` that describes the structure you want:

```json
"output_config": {
  "format": {
    "type": "json_schema",
    "schema": {
      "type": "object",
      "properties": {
        "name": {"type": "string"},
        "email": {"type": "string"}
      },
      "required": ["name", "email"],
      "additionalProperties": false
    }
  }
}
```

A supported model such as `claude-opus-5-6` puts the resulting JSON in the text content block of the response, which is where you read it. If you work through an SDK, its helpers populate `output_config.format` on your behalf and parse the reply into your own type.